# True or False: Context, Knowledge and Limits Around Claude Sonnet 4.6

**1. Claude Sonnet 4.6 has a smaller context window than Claude Sonnet 5.6.**
False. Both hold 1M tokens, as do Claude Fable 5.2, Claude Opus 5.6 and Claude Haiku 5.5. All five also share a 128K-token output cap on the synchronous Messages API.

**2. Claude Sonnet 4.6 can describe an uploaded photo but cannot return a picture.**
True. It accepts text and images and produces only text.

**3. A million tokens always equals the same number of words.**
False. The tokenizer, which splits text into tokens, decides. The current one, introduced with Claude Opus 4.7, fits roughly 555k words or 2.5M Unicode characters into 1M tokens, while earlier models fit about 750k words. A 200k-token span is roughly 150k words.

**4. Claude Sonnet 4.6 is most reliable about events through January 2026.**
False. January 2026 is its training data cutoff. The reliable knowledge cutoff, through which knowledge is most extensive and dependable, is August 2025. Fable 5.2 and Haiku 5.5 reach June 2026, and Opus 5.6 and Sonnet 5.6 reach October 2026.

**5. Adaptive thinking is marked "always on" for all five models.**
False. Adaptive thinking lets a model decide how much to think. It is always on for Fable 5.2, Opus 5.6 and Sonnet 5.6, but Haiku 5.5 and Sonnet 4.6 carry no such designation.

**6. Sonnet 4.6 is the only model that can write 300k tokens in a batch.**
False. On the Message Batches API, the beta header `output-300k-2026-03-24` also covers Claude Opus 5.5, Opus 5, Opus 4.8, Opus 4.7, Opus 4.6, Sonnet 5.5, Sonnet 5 and Haiku 5.5.